**Why a long-lived shell needs an end marker**

Consider a job given to Claude through the bash tool (`bash_20250124`) on the Claude API: install a library, write a script, run it. Claude can spread this over three tool calls, first `pip install requests`, then a `cat > fetch_joke.py << 'EOF'` heredoc that writes the file, then `python fetch_joke.py`. The session maintains state between commands, so the file written by the second call is available to the third. An application provides this by starting one bash process, keeping it alive, and sending every command into it.

Keeping the process alive creates a reading problem. A pipe connected to a live process never reports end-of-file, so the reader cannot tell when one command's output has finished. The solution is a sentinel, a unique line printed after each command. In Python, with `self.process` as the running shell:

```python
sentinel = f"__CLAUDE_BASH_DONE_{uuid.uuid4().hex}__"
self.process.stdin.write(f"{command}\necho {sentinel}\n")
self.process.stdin.flush()

output = []
for line in self.process.stdout:
    if sentinel in line:
        break
    output.append(line)
```

The loop reads stdout alone, which is enough when the shell was started by `subprocess.Popen` with `stderr=subprocess.STDOUT`. That setting merges errors into the same stream in order, so an error message appears at the point where it occurred.

The technique has one gap. If a command hangs, its sentinel never arrives and the loop waits forever, since this minimal code has no deadline. A complete implementation adds a timeout that kills the shell along with every process it started and then restarts the session. Passing `start_new_session=True` to `Popen` prepares for this by placing the shell in its own process group, which lets the timeout kill every child.